**Code review question: a teammate's Linked billing handler logs any error from the pushed authorization request, then redirects the browser to the approval step anyway. Acceptable?**

Ask for a change. Linked billing, a beta Claude Platform feature, lets a customer approve your OAuth app so that Claude API requests can be billed to their Claude organization. The pushed authorization request is where that linking flow starts, and the browser redirect is conditional on it. When the request fails, don't redirect the browser. Move the redirect into the success path, and end the handler's failure path without sending the customer onward. Keep in mind that endpoints, parameters and behavior of Claude Platform OAuth can change during the beta.